L'Oréal uses Claude in two primary ways, according to the Claude customer case study on the cosmetics company. The first is within AI assistants that require high-quality reasoning capabilities. The second is across L'Oréal's software development lifecycle, where Claude is used through tools like GitHub Copilot and Claude Code.